**Q: Paid Claude plan or Claude Console: how do I know which one I need?**

Start from what you want to do. To build an application or integration on Claude models, use the Claude Console, Anthropic's developer platform, which provides API keys and access to the models. For a better chat experience on the web, desktop, or mobile, choose a paid Claude plan, which offers features like more usage and priority access during high-traffic periods. A developer connecting Claude to their own software needs the Console, while someone who chats with Claude on their phone is looking for a paid plan. If both describe you, sign up for a plan and set up Console access separately. The API is billed separately, though Claude Max, Ultra, and Team plans include monthly API credits.